**Questions about a Python client that passes no credentials (Idira SWA with spiffe-helper)**

A service running under Idira Secure Workload Access (SWA) contains only this:

```python
import anthropic

client = anthropic.Anthropic()

message = client.messages.create(
    model="claude-opus-5-6",
    max_tokens=1024,
    messages=[{"role": "user", "content": "Hello, Claude"}],
)
print(next(block.text for block in message.content if block.type == "text"))
```

*How does it authenticate with an empty constructor?*
It uses Workload Identity Federation. SWA issues the workload a JWT-SVID, a short-lived JSON Web Token holding its SPIFFE ID, and a tool called spiffe-helper writes that token to a file. The Anthropic Python SDK finds the file and the federation settings in the environment, then exchanges the JWT-SVID for an Anthropic access token.

*What has to be in the environment?*
Five variables. `ANTHROPIC_IDENTITY_TOKEN_FILE` holds the path `/run/swa-agent/anthropic/token`. The remaining four hold IDs: `ANTHROPIC_FEDERATION_RULE_ID` for the federation rule, `ANTHROPIC_ORGANIZATION_ID` for the organization, `ANTHROPIC_SERVICE_ACCOUNT_ID` for the Anthropic service account, and `ANTHROPIC_WORKSPACE_ID` for the workspace.

*spiffe-helper replaces the file before the token expires. Does the SDK notice?*
Yes. Whenever a new access token is needed, the SDK reads the file again. The alternative setup, where a token provider function fetches the JWT-SVID, follows the same pattern: the function is invoked for each new access token.

*Is a reply from Claude enough proof that federation works?*
Two signs are needed: the reply, and a successful exchange on the **Authentication events** tab of the Workload identity page in the Claude Console (`platform.claude.com/keys/workload-identity?tab=history`). A reply with no exchange means that the SDK picked up another credential, so unset `ANTHROPIC_API_KEY` and `ANTHROPIC_AUTH_TOKEN` and retry.

*Who should be able to read the file?*
Only the workload, because any process that reads it can call the Claude API as that workload.